**Briefing: What Stands Behind an Entry in "Claude Code Setups"**

**Subject.** "Claude Code setups" is the title of the `claude-code/` directory in anthropics/claude-code-playground, a GitHub repository of Claude Code setups, skills and demos.

**Origin of the entries.** The directory documents how members of the Anthropic DevRel team actually configure Claude Code. It keeps one kind of setup per subdirectory, across `hooks/`, `claude-md/`, `settings/`, `workflows/` and `mods/`.

**What the entries have in common.** The directory's README, `claude-code/README.md`, states that each entry follows two things from the repository: the `_template/README.md` template and the pre-flight checklist. The statement covers every entry in the directory, whichever subdirectory holds it.

**What the entries do not promise.** Following a template and a checklist does not turn an entry into guidance. The same README describes the contents as personal setups, shared as-is, and says that they are not recommendations. The repository's top-level README adds that the playground is not an official Anthropic product, that nothing in it is "best-practice canon", and that entries carry no support and no guarantee that they still work. The DevRel team maintains the repository, but examples may break as Claude Code, the Claude API and the models change.

**Contributions.** According to the top-level README, the team is not yet accepting outside contributions, and issues and pull requests from outside Anthropic may be closed without review.